Writing a wrapper library for his agency's internal tools, Kenji reaches the call that retires a container of agent memories on Amazon Bedrock. He has guessed that the reply is an empty acknowledgment and has typed his function to return nothing.

That guess loses information. For Claude Managed Agents on Amazon Bedrock, the beta Archive a Memory Store endpoint, `POST /anthropic/v1/memory_stores/{memory_store_id}/archive`, returns a `BetaManagedAgentsBedrockMemoryStore` object. This object represents the memory store itself, the named container for agent memories that is attached to sessions via `resources[]`. Its `type` in the example response is `"memory_store"`.

Kenji changes his wrapper to parse and return that object. The same type comes back when the store was already archived, in which case it is returned unchanged. He also notes in the function's comment that archiving is irreversible.